Migrating between the two versions of Claude Models on Google Cloud changes the ID format only when the model predates the Claude 4.6 generation. A dateless ID in the Claude API format, like `claude-sonnet-4-6`, has the same shape on both. Claude Haiku 4.5 is different: the Anthropic managed version follows the Claude API with `claude-haiku-4-5-20251001`, and the Google managed version writes `claude-haiku-4-5@20251001`. The second spelling comes from the Google managed pattern `claude-{name}-{major}-{minor}@{YYYYMMDD}`.